**My homemade stream assembler saves every block once it closes. A teammate says that breaks with resumable turns. Is she right?**

She is. With Resumable Messages, the beta Claude API feature that pauses a long turn and continues it in a later request, a block can close unfinished. Such a block closes with `incomplete: true`, and your assembler should keep it out of `content`. The API replays incomplete blocks itself when you resume, so they aren't sent back.

Keep streaming each request of the turn, as you would any long request. If you switch to an Anthropic SDK, you can skip the manual assembly and read the final message, through `stream.get_final_message()` in Python. It has the same fields as a response without streaming.